Getting several AI agents to work together as one multi-agent system means both building the agents and connecting them so they can collaborate. Anthropic and Google Cloud jointly present a webinar on that topic, available on demand, with a speaker from each company: Alex Notov from Anthropic and Ivan Nardini from Google Cloud. The session is titled "Deploying multi-agent systems using MCP and A2A with Claude on Vertex AI", where MCP is Model Context Protocol and A2A is the Agent-to-Agent protocol.